An engineer on a platform team wants to hand parts of a research job to separate helper agents, and he is unsure what to write down for each one or where that setup is even possible.

In the research agent example of Anthropic's "Skills explained" guide (March 5, 2026), those helpers are subagents: self-contained agents with their own context and tool permissions. The step that configures them is marked "Claude Code/SDK only." Each sample definition gives a name, a description of what the subagent does and when to use it, and a tools list. A `---` separator follows, and then the role instructions. One sample begins like this:

```
name: technical-analyst
description: Analyze technical architecture, implementation approaches, and engineering decisions. Use for technical competitive analysis.
tools: Read, Bash, Grep
---
You are a technical architect analyzing competitor technology choices.
```

The lines above the separator identify the subagent and its tools; the text below it tells the subagent how to work.